Six people on Nadia's enterprise team each judge renewal risk their own way, so forecast calls turn into arguments about what "at risk" means. She has just refined an audit in Claude Cowork that reflects her standards and wants everyone to use it.

A customized skill fits. A plugin skill in Cowork is a starting point, and a few minutes of conversation adapts it. She types:

```
Make what we've done in this task so far into a skill, or edit the /pipeline-review skill with my feedback.
```

`/pipeline-review` comes from the Sales plugin. The customized skill carries her team's scoring rubric, usage thresholds, and save-play library. Nadia shares it so that every customer success manager (CSM) and account executive (AE) in the segment runs the same audit.